# Troubleshooting: programmatic tool calls are not recognized after a version change

**Applies to:** programmatic tool calling on the Claude API, where Claude's code calls your tools from a code execution container. The feature needs code execution version `code_execution_20260120` or later and a supported model such as `claude-opus-5-6`.

**Symptom.** The request now declares code execution version `code_execution_20260521`. The client checks each `tool_use` block for `caller.type` equal to `code_execution_20260521` and never finds a match.

**Cause.** Every `tool_use` block has a `caller` field that reports how the tool was called. A traditional call from the model shows `"caller": {"type": "direct"}`. A call from Claude's code is always tagged `code_execution_20260120`, whichever code execution version the request declared:

```json
{
  "type": "tool_use",
  "id": "toolu_xyz789",
  "name": "query_database",
  "input": { "sql": "<sql>" },
  "caller": {
    "type": "code_execution_20260120",
    "tool_id": "srvtoolu_abc123"
  }
}
```

**Fix.** Compare `caller.type` with `code_execution_20260120`.

**What does not need changing.** The `allowed_callers` field on your tool definitions, which lists the contexts that can call each tool, accepts `"code_execution_20260120"` and `"code_execution_20260521"` interchangeably. A request that uses either tool version satisfies a tool that lists either caller, so definitions written with the earlier string keep working.

**Related problem: which script made this call?** Use `caller.tool_id`. It equals the `id` of the code execution `server_tool_use` block that issued the call. For the block above, look for the `server_tool_use` block whose `id` is `srvtoolu_abc123` to find the run that requested the query.